When a session's threads do not fit in one response, a Managed Agents client on Amazon Bedrock continues the listing by copying the `next_page` cursor out of the response and sending it with the next call. The cursor goes in the optional `page` query parameter of List Session Threads, `GET /anthropic/v1/sessions/{session_id}/threads`, which belongs to the Claude API's beta Managed Agents API. The value is opaque and is not a page number chosen by the caller. Movement through the list runs in one direction only, forward.